# Annotated diff: a request logger on `AsyncAnthropic`, 0.x to 1.x

The Python module below logs a request ID and the raw body of a Messages call made through `AsyncAnthropic`. It uses `.with_raw_response`, which hands back a response object carrying headers and body.

```diff
-from anthropic._legacy_response import LegacyAPIResponse
+from anthropic import AsyncAPIResponse

 raw = await client.messages.with_raw_response.create(...)
-print(raw.headers["request-id"], raw.text)
-message = raw.parse()
+print(raw.headers["request-id"], await raw.text())
+message = await raw.parse()
```

**The import.** In `anthropic` 0.x both clients produced `LegacyAPIResponse`. In 1.x an async client produces `AsyncAPIResponse`, exported as `anthropic.AsyncAPIResponse`; a sync module would import `anthropic.APIResponse` instead. Type annotations follow the same substitution.

**The request line.** It carries no diff marker, since the call was awaited in 0.x and still is.

**The print line.** Half of it changes. `raw.headers` is metadata and stays a plain attribute, as do `.status_code`, `.url`, `.request_id`, `.retries_taken`, `.http_response` and `.elapsed`; none of these is ever awaited. `raw.text` gains both parentheses and an `await`.

**The parse line.** Body reads on `AsyncAPIResponse` are coroutines: `parse()`, `json()`, `text()` and `read()`. Byte iteration is written `async for chunk in raw.iter_bytes():`.

**What the diff omits.** Elsewhere the module reaches JSON through `raw.http_response`, the only route that `LegacyAPIResponse` offered for JSON and iterators. Version 1.x exposes `json()`, `iter_bytes()`, `iter_text()` and `iter_lines()` on the response object, so `await raw.json()` is available, but the `http_response` route still functions and was kept to hold the change small.